`thinking-binding-controls-2026-08-01` is a beta header that, on the Claude API and Claude Models on Google Cloud (Google managed), reports thinking blocks dropped for coming from another account. Claude Fable 5.2 and Claude Mythos 5.2 blocks work only in the producing account or a linked one, and the API removes them from any other account's request, which still succeeds. With the header set, the response lists every such block in `input_transformations` with `reason: "organization_binding_mismatch"`.